Claude Managed Agents became ABC Legal's agentic harness after the company's CTO, Brandon Fuller, evaluated multiple frameworks. Anthropic's August 17, 2026 customer story lists his specific criteria. The platform had to offer versioning, observable sessions, workspace billing, model selection, memory primitives and MCP wiring. The requirement that he treated as most critical was that there be no infrastructure to babysit.